Noor is planning a literature-review agent on the Claude API that will read long papers, discuss them with her, and resume next week. She wants a worked case that resembles hers.

The research agent in the Claude Cookbook context engineering notebook (March 20, 2026, using `claude-sonnet-4-6`) shows three separate problems. Reading eight documents of about 40K tokens each produces roughly 320K tokens of tool results, well into the range of context rot, where recall declines as the context grows. Most of it can be re-read, so it is a clearing problem (`clear_tool_uses_20250919`, beta header `context-management-2025-06-27`). The agent's running commentary and the user's follow-up questions form a long dialogue, a compaction problem (`compact_20260112`, beta header `compact-2026-01-12`). Retaining a Session 1 finding in Session 2, such as killifish being the shortest-lived vertebrate, is a memory problem (`memory_20250818`, no beta header). Noor's agent divides the same way.